To keep a valuable secret away from an experimental agent, a developer at a car wash chain tucks it into a second workspace. The secret is the key that changes prices at every location. The experiment drafts replies to online reviews. Both workspaces live in the same Google Cloud project.

That placement does not give the intended separation on Claude Models on Google Cloud (Anthropic managed). There, Google Cloud IAM controls access to Claude Managed Agents (beta), and a role granted for the review-reply workload also applies to every other workspace in that project, including the one created for the pricing key.

The vault, the Managed Agents store for that credential, has a different trust level, so it belongs in a separate Google Cloud project rather than a neighboring workspace. Put the pricing workload in that project too, and leave the experiment where it is.